**Q: Our marketplace's last sync ended in `failed_auth`, and the commit SHA in Terraform didn't move. My guess is that's by design. Is it?**

It is. The `last_sync_read_sha` attribute of the Anthropic Terraform provider's `anthropic_beta_plugin_marketplace` data source holds the commit read by the last synchronization attempt that reached the repository. An attempt that ends in `failed_auth` or `failed_transient` leaves it unchanged.

The SHA records what was read, whether or not its content was then accepted, so check `sync_status`, the outcome of the most recent synchronization, before treating that commit as accepted. The attribute is null until an attempt has first read the repository, and it is also null for a plugin marketplace that is not synchronized from a repository.